**k12-teacher-skills CLA: any duty if something I represented turns out to be inaccurate?**

Yes, you have to tell Anthropic. In Section 8, "Notification," of the Individual Contributor License Agreement (CLA) v2.2 for the k12-teacher-skills project, you agree to notify Anthropic, PBC of any facts or circumstances you become aware of that would make your representations inaccurate "in any respect." The representations are the statements you make by accepting the agreement, such as that you are legally entitled to grant the license and that each Contribution is your original creation. The duty attaches to facts and circumstances that come to your awareness.